Which sites Claude may open is a choice available to admins in organizations that run the desktop app with model inference going through a provider they configure. The same admins decide whether the browsing feature is on at all, since it starts off by default. Both controls belong to the built-in browser in Claude Desktop on third-party (3P), announced in Anthropic's changelog on Sep 17, 2026.